Usage figures for a past Zoom Meeting SDK meeting come from the Zoom Reports API in the Zoom plugin's minutes-calculation guide. Two GET requests supply them, one for the meeting itself and one for its participants, with `page_size: 300` set on the second. They run at the same time under `Promise.all`, and each sends a Bearer access token in the `Authorization` header. The function wrapping these calls is `getMeetingUsage(meetingId)`.

```
GET https://api.zoom.us/v2/report/meetings/{id}
GET https://api.zoom.us/v2/report/meetings/{id}/participants
```